When a single memory has to come out of a memory store on the Claude API, the application sends an HTTP `DELETE` request to that memory's own URL, which is built from the store's ID and the memory's ID. The operation is called Delete a Memory, and it is in beta. Its route is shown here:

```
DELETE /v1/memory_stores/{memory_store_id}/memories/{memory_id}
```